**What does "Unexpected value(s) ... for the `anthropic-beta` header" mean?**

*First week with the Claude API, and this showed up in my logs after I pasted in a snippet that enables some experimental feature.*

The Claude API refused a beta feature name in your request, and the text between the first pair of backticks is the value it refused. With `invalid-beta-name` as the offending value, the full message reads:

```
Unexpected value(s) `invalid-beta-name` for the `anthropic-beta` header. Please consult our documentation at platform.claude.com/docs or try again without the header.
```

It arrives with a `400` status, either because the name is invalid or because your organization has no access to that beta. The message offers two next steps: check the quoted value against the documented name, or resend the request without the header.